`/ship` and `/steward`, the Claude Code commands that help get a pull request ready to merge, can connect to a company's own self-hosted GitLab or Bitbucket Data Center server. The connection is unavailable if you use a Claude API key, a cloud provider, a Claude apps gateway, or a HIPAA-ready organization. GitHub Enterprise follows a different route: you sign in with the GitHub CLI, `gh`, rather than connecting the server through `/ship`. Hosts other than GitHub need Claude Code v2.1.348 or later. Connect only a server you trust, since it receives your saved password or token.